**Q: Our team is new to Claude Code and the list of customization features is overwhelming. Which one comes first, and is there a sensible sequence after that?**

Begin with CLAUDE.md, the persistent context that Claude Code loads in every conversation, and put your project conventions in it. Add each other extension when its specific trigger comes up. Most teams adopt them in roughly this order:

1. CLAUDE.md
2. Output style
3. Skills
4. MCP server
5. Code intelligence plugin
6. Subagent
7. Hook
8. Plugin

The order is approximate, and each step has a recognizable signal. Repeatedly asking Claude to be shorter points to an output style, retyping the same prompt points to a skill, and a second repository needing the same setup points to a plugin.